The `configs` array of `agent_toolset_20260401`, the prebuilt toolset in Claude Managed Agents, holds per-tool overrides. Paired with `"enabled": false` in the toolset's `default_config`, it works as an opt-in list: each entry with `"enabled": true` turns one built-in tool on, and every other tool stays off. The following definition gives the agent only `bash` and `read`, both under the `auto` permission policy, in which the server evaluates each call:

```json
{
  "tools": [
    {
      "type": "agent_toolset_20260401",
      "default_config": { "enabled": false, "permission_policy": { "type": "auto" } },
      "configs": [
        { "name": "bash", "enabled": true },
        { "name": "read", "enabled": true }
      ]
    }
  ]
}
```